**Q: Is the Ramp Data plugin for Claude only about AI spending?**

No, AI spending is only one part of it. Ramp Data, which Claude users reach through the Ramp Data MCP, includes both Ramp Rate and the AI Index. Ramp Rate covers vendor adoption, pricing, and switching trends. The AI Index covers how businesses are spending on AI. A question about trends in businesses switching vendors falls under Ramp Rate, while a question about business spending on AI falls under the AI Index. Its Claude marketplace listing says that Ramp Data comes from billions of dollars in real corporate spend across 50,000+ businesses.